The dpa-review skill, found in the privacy-legal plugin of Anthropic's claude-for-legal GitHub repository, treats FERPA as one of its federal overlays. The trigger is education records held by a school or by a service provider acting for a school. When it applies, the skill says the Data Processing Agreement needs three things: a "school official" / directory-information framing consistent with 34 C.F.R. § 99.31, parental-consent flow-through, and handling of state student-privacy analogs. The analogs it names are NY Ed Law 2-d, CA SOPIPA and IL SOPPA.